**Artifacts and usage limits**

Claude artifacts, including designs, decks, and docs, draw on the usage limits each user already has. On Team and Enterprise plans, those limits are shared with everything else the user does in Claude, Claude Code included. Admins have no separate artifact allowance to provision when they make artifacts available.